Laravel Boost, a plugin in the Claude marketplace, integrates directly with a Laravel project, and it does so through Artisan commands, the commands run with `php artisan`. Its listing describes the help it offers as context-aware and aimed at common development workflows. Four such workflows are named: Eloquent database queries, route management, schema migrations, and framework-specific code generation.